The Tana listing in the Claude marketplace includes five tools whose names refer to calendars, events and meeting transcripts:

```
listCalendars
listEvents
readEvent
createEvent
readFullTranscript
```

One name concerns calendars, three concern events, and `readFullTranscript` concerns transcripts. Tana describes itself as turning meetings into shipped work and structured knowledge, and it names meeting transcripts among the content that Claude can use as context once Tana is connected.